Attaching roles to an RBAC (role-based access control) Group is done in the admin settings, and the API behind the group lookup treats that attachment as read-only. A Terraform configuration can still see which roles a group has. The attached RBAC Role IDs are returned as a List of String in the attribute `role_ids`, which the public beta Anthropic Terraform provider exposes on its `anthropic_beta_rbac_group` data source.